Markifact's LinkedIn Ads MCP, which the LinkedIn Ads by Markifact plugin uses in Claude, manages three kinds of settings for LinkedIn Ads: budgets, bids and targeting. The plugin's Claude marketplace listing says that each change, including changes to these settings, waits for the user's approval. On the reporting side, the same listing names two breakdowns, by job title and by company.